**Edit, Write, and NotebookEdit: encoding requirement in Claude Code**

The Edit, Write, and NotebookEdit tools in Claude Code refuse to change a file that is not valid UTF-8 and also lacks a little-endian UTF-16 byte-order mark. Both conditions have to hold for this refusal. Files that are refused include non-ASCII text saved in a legacy encoding such as Windows-1252 or Shift-JIS, binary files, and UTF-8 files that contain an invalid byte sequence.